The Connection page under Desktop 3P in the Enterprise Admin Console is shared by Claude Desktop and the Claude for Microsoft 365 add-in. If it uses Bedrock Mantle or a custom Bedrock base URL, which the add-in doesn't support, the admin has two options. One is to change the connection there, which also changes it for Claude Desktop. The other is to turn off "Allow sign-in from the Claude add-in" under Office Agents, deploy the add-in with its own connection, and ask members to select "Sign out".